A quality analyst at a mapping startup reviews the same files week after week and wants each Claude Code review kept somewhere, so next week's results can be compared with this week's.

Plugin data management is the command pattern for that. The command-development reference in Anthropic's plugin-dev plugin recommends it for commands that need persistent data storage. Its example stores data in a `cache` folder inside the plugin directory, which `${CLAUDE_PLUGIN_ROOT}` resolves to, and allows bash, reading and writing:

```markdown
---
description: Save analysis results to plugin cache
allowed-tools: Bash(*), Read, Write
---

Cache directory: ${CLAUDE_PLUGIN_ROOT}/cache/

Analyze @$1 and save results to cache:
!`mkdir -p ${CLAUDE_PLUGIN_ROOT}/cache && date > ${CLAUDE_PLUGIN_ROOT}/cache/last-run.txt`

Store analysis for future reference and comparison.
```

The bash line creates the folder and records the run's date in `last-run.txt`, while `@$1` references the file given as the first argument.